The Actively plugin for Claude is designed for four groups of users: SDRs (sales development representatives), AEs (account executives), AMs (account managers) and revenue leaders. Its Claude marketplace listing describes them as people who need deep, contextual account knowledge directly inside Claude. The tasks it names range from meeting prep and deal strategy to territory prioritization.